End users sometimes want the reasoning behind a reply, such as why one discount order costs less than another. The Claude API can serve that need by streaming a summary of Claude's thinking before the answer text. A developer requests it through the `thinking` parameter, whose `display` key takes the value `"summarized"`. In Python, on a client made with `anthropic.Anthropic()`:

```python
with client.messages.stream(
    model="claude-opus-5-6",
    max_tokens=16000,
    thinking={"type": "adaptive", "display": "summarized"},
    messages=[{"role": "user", "content": prompt}],
) as stream:
    for event in stream:
        print(event.type)
```